**Editing existing forms with Jotform in Claude**

The Jotform connector for Claude edits forms as well as creating them. Through conversation, and at any time, a user can add fields, remove them, reorder them, and customize a form's layout and theme. Its marketplace listing gives this example prompt: "Update my IT Support Request form by adding a priority dropdown and department selector."